**Q: What does a tracked sourcing event look like in Claude for Manufacturing's supplier-quote-request skill? What fields are in it?**

Each event's entry in the `## Sourcing events` block has a heading, then one line giving Trigger, Breaks, Due and Status. Below that is a table with seven columns: Supplier, Approval, Drafted, Sent (per buyer), Due, Response and Chased. Here is the skill's example, cut to one supplier row:

```
### SRC-2026-10-14-PN-4471-B-BO — black oxide, PN-4471-B Rev 2 (Fairview)
Trigger: quote EH-RFQ-0912 line 1 | Breaks: 50, 200 each | Due: 2026-10-28 | Status: open
| Supplier | Approval | Drafted | Sent (per buyer) | Due | Response | Chased |
|---|---|---|---|---|---|---|
| VEND-5141 Example Metalworks | not confirmed approved | 2026-10-14 | 2026-10-14 | 2026-10-28 | none | - |
```

The Sent column is labelled "per buyer" because a send is recorded only when the buyer reports it.